**I'm streaming replies on a message thread with server-side fallback turned on. Where in the events does it say that a different model did the work, and does that matter?**

Read the final `message_delta` event and check `usage.iterations` for a `fallback_message` entry. For a response that isn't streamed, look in `usage.iterations` on the message itself. An entry there means that a fallback model wrote the response.

It matters for your next turn. A Claude API message thread (beta, header `message-threads-2026-08-12`) keeps one model, so the API doesn't store a turn written by a fallback model. The reply reaches you as usual, but its `id` can't serve as `previous_message_id` in a continue request. Send the full conversation in a new create request instead.